**Team memo: retiring our prefills before we leave Claude Opus 4.5**

Claude Opus 4.5 is deprecated on Anthropic-operated platforms, and its recommended replacement doesn't accept a prefill, meaning an `assistant` message placed last in `messages` for Claude to continue. Please rework each prefilled Messages API call as described here.

Begin every rewrite the same way: make a `user` message the last entry in `messages`. After that, the purpose of the old prefill decides the replacement.

| What the prefill was for | Replacement |
| --- | --- |
| JSON that follows a schema | Structured outputs |
| Some other output format | A description of the format in the system prompt |
| Skipping a preamble | A system prompt request for a direct answer |

The system prompt is the request's `system` field. Its instructions don't guarantee how a response starts, so check the returned text in code.

For the ticket router, which must return one of a few queue names, use structured outputs and list the names in an `enum`. That holds the value to fixed options, with capitalization as the exception on Claude 5.5 and earlier models.

Don't add structured outputs while the prefill is still in place. On Claude 4.5 and earlier models, a prefilled request that also sets `output_config.format` fails with a 400 error. Delete the final `assistant` message in the same change.

Calls that stay on Claude Opus 4.5 for now face one more rule: a prefill that ends in whitespace also produces a 400 error. In both cases, read the error's `message` to learn the cause.